A podcast network and its sister record label share one internal app, and its developer holds several keys of unclear origin. One returns a 400 when asked for staff Claude course data, and another returns a 404.

For Claude Academy enrollments in the Admin API, the organization behind the key decides the outcome of `GET /v1/organizations/academy/enrollments`:

- A key whose organization isn't a Claude Enterprise organization gets 400 `this endpoint is not supported for this organization type`.
- A key for a parent organization gets 404.

What works is a key created in claude.ai in the Claude Enterprise organization whose enrollments are wanted. To read the label's enrollments, the developer needs a key made in the label's own organization. An organization with HIPAA readiness enabled gets an identical 404, so that cause needs ruling out too.